Every Monday, Dana attaches a folder of supplier invoices to a message on her Windows PC and asks Claude to summarize them. She had trained herself to reach for the mouse when the permission question popped up, because tapping Enter out of habit used to dismiss it and her message never went out.

That workaround is no longer needed in Claude Desktop v20.24353.0, released on 2027-01-05. The release changed the folder access question, which appears when a message is sent with a folder. On both Windows and macOS, pressing Enter at that question began allowing the folder. Before the change, Enter on Windows canceled and the message wasn't sent. On this version Dana can send the message and press Enter to grant access, and she should avoid Enter as a way of backing out.